An owner who described a weekly or monthly report once should not have to describe it again. To prevent repeat questioning, Claude is instructed to look for a saved definition before anything else, each time the pack runs, and to skip the interview if one is found. This rule, "Do not re-interview the owner about a saved pack," belongs to report-pack, a skill in Anthropic's Small Business plugin (anthropics/knowledge-work-plugins).